Gross-to-net payroll for Estonia, together with the TSD declaration, is part of what one country pack for the Arfiti ERP covers. In that pack the TSD declaration belongs with payroll, while the KMD2 CSV and the KMD INF annex belong with the monthly VAT return. The pack appears in the Claude plugin marketplace under the name Arfiti Estonia.